A company selling warehouse-labeling software had an ambitious idea in November 2025: an agent that looks at screenshots of a legacy desktop program, operates it, and then writes replacement code. The team had ruled out earlier Opus models on price.

Claude Opus 4.5, launched on November 24, 2025, changed that calculation. Anthropic introduced it as its most intelligent model at the time, combining maximum capability with practical performance. It was positioned for complex specialized tasks, professional software engineering and advanced agents.

The project leaned on three abilities, and Opus 4.5 brought step-change improvements in each: vision for reading the screens, computer use for operating the program, and coding for the rewrite. It also came at a more accessible price point than previous Opus models, which answered the team's original objection.